`[DOWNLOAD_BUSY]` and `[DOWNLOAD_FAILED]` are download errors in Claude Desktop SSH remote sessions. `[DOWNLOAD_BUSY]` reads `Try again in a few minutes`, and if it keeps returning, check whether a proxy limits downloads from `downloads.claude.ai`. `[DOWNLOAD_FAILED]` calls for checking the connection of the device that runs Claude Desktop. The same check applies to `Couldn't prepare the deploy locally` when it comes with a network code such as `[ETIMEDOUT]`.